**Should every miss in the usage data be chased?**

No. An engineer reviewing Claude API usage may see that most requests read from the prompt cache and that the remaining misses cluster in batch jobs whose requests ran concurrently. Neither finding justifies a change. Strong read rates mean the caching setup can be left alone, and misses between simultaneously processed batch requests fall outside the category of cache breakers, the faults that actually stop a prefix from being reused.